# Platform Notes for Claude Code 2.1.314: Bedrock, Datadog, macOS and the Cloud

Some changes in Claude Code version 2.1.314 matter only on a particular platform or integration. These notes sort four of them by where they apply.

On Amazon Bedrock, reached through the Claude apps gateway, an upstream can now use `guardrail_trace`. When a Bedrock guardrail filter fires on a request, the log records which filter it was and omits the text that matched.

For Datadog, the change sits in the `/claude-api` skill. The setup it gives for API tracing now sends the following header, matching the Console:

```
dd-llmobs-enabled: true
```

On macOS there are two items. The `/claude-api` skill dropped an outdated `xattr` step from its install instructions for `ant`. Separately, `git grep` now runs in the C locale in most commands that Claude runs. The reason is a reported memory leak in the macOS regex library on files that aren't valid UTF-8, which the locale change is meant to avoid.

In the cloud, a failing setup script no longer stops a session from opening. Cloud sessions from the web, desktop and mobile apps start even if the script exits with an error. Scheduled tasks gained something as well: their runs in Anthropic's cloud load whichever plugins are enabled on the user's claude.ai account.